Nkechi, a test automation contractor, is writing sample data for streaming tests in the Anthropic TypeScript SDK. She has five nearly identical cases, one of which changes an environment variable, and she is unsure how to represent a field that the server doesn't send.

The `CLAUDE.md` in anthropics/anthropic-sdk-typescript has a rule for each point. Fixtures, the canned data that tests run against, are built from what the server sends, and any keys and IDs in them are obviously fake. In a stream fixture, a key the server omits is left out entirely instead of being set to `null`.

Cases that differ only in input share one parameterized test, a single test run over several inputs, so her near duplicates merge. A test that changes an environment variable or other process state has to put it back afterward.